**Recording a late result without calling the model again**

Tools sometimes finish after a Claude Managed Agents (beta) session has already stopped at its spending limit. Their output can still be submitted: the platform stores it, sends no fresh request to the model, and leaves the session waiting at its budget. A client should therefore not expect the agent to react to that output yet. Events handled this way are called settle events, because they settle work already underway, and `user.tool_result` and `user.custom_tool_result` are two of them.